Two separate Claude agents run a school district's enrollment workflow: one works a state web form, the other types into a desktop records program, and a glue script passes notes between them. The developer split them because both would need an action called `screenshot`.

One Messages API request can carry both. The browser use tool, which acts on webpages in a browser the application runs, is declared with this entry:

```json
{ "type": "browser_toolset_20260801" }
```

It can sit in the same `tools` array as any version of the computer use tool (desktop control through screenshots and coordinates) that the chosen model accepts, plus custom tools and other Anthropic-provided tools. Shared member names are allowed because `toolset_name` distinguishes Claude's calls: a browser call carries `"toolset_name": "browser"`, so the dispatcher routes on that field together with `name`. The browser use tool isn't currently available in Claude Managed Agents.